**Q: Will my `system` text be ignored or overwritten once the computer use tool is in the request?**

It's still respected. Including the computer use tool makes the Claude API generate a system prompt specific to computer use, and your `system` parameter is used in building the combined prompt, just as with regular tool use. The generated part resembles the tool use system prompt but begins this way:

> You have access to a set of functions you can use to answer the user’s question. This includes access to a sandboxed computing environment. You do NOT currently have the ability to inspect files or interact with external resources, except by invoking the below functions.